Payday is Friday at Nadia's catering company, and several clients still owe on old invoices. She usually checks the bank balance, writes awkward reminder emails, and prepares wages as three separate chores.

The `/plan-payroll` skill in the Small Business plugin for Claude combines them into one ask. It checks that she will have the cash for payroll, drafts reminders for the overdue invoices, and gets the payroll run ready. Behind it, three skills run: `cash-flow-snapshot`, `invoice-chase` and `payroll-prep`, and Claude asks for her decision between steps. The reminders are drafts for Nadia to read, and she is the one who submits the payroll run. She starts it by typing `/` in the chat bar and picking `/plan-payroll`.